A finance lead no longer trusts the hourly labour figure that was entered during setup. She would rather have no number stored than a wrong one, but she wants to know what stops working once it is gone.

The `onboarding` skill in the Claude for Manufacturing plugin supports this request. "Clear our rates" or "remove the labour rate" sets the named rates to **not set**. The change is made only after the same explicit yes that a rate update needs, so asking for it does not remove anything yet.

The skill also tells Claude to say which lines each cleared rate will block from then on. This matters because `quote-build` and `daily-production-report` price from the stored commercial rates, which are labour rate, burden rate, margin rules and downtime cost per hour.